**Cheat sheet: the shapes of `openTelemetry` in the Anthropic PHP SDK**

The name `openTelemetry` turns up in two places in PHP code that calls the Claude API. On the constructor, `new Client(...)`, it is a named argument and configures that client. On an individual call, it is a key inside the `requestOptions` argument and applies to that call.

| Goal | Level | What to write |
|---|---|---|
| Pick a specific tracer provider | Client | `openTelemetry: ['tracerProvider' => $tracerProvider]` |
| Record content | Client | `openTelemetry: ['traces' => ['contentMode' => 'content']]` |
| No spans from this client | Client | `openTelemetry: false` |
| Attach a conversation ID | Call | `requestOptions: ['openTelemetry' => ['conversationId' => 'conv_42']]` |

A tracer provider is the OpenTelemetry object that tracers and their spans come from. Watch the depth of the two array keys: `tracerProvider` sits at the top of the client option, while `contentMode` is wrapped in a `traces` array. Both fit in one constructor call.

```php
use Anthropic\Client;

$client = new Client(
    openTelemetry: ['tracerProvider' => $tracerProvider, 'traces' => ['contentMode' => 'content']],
);

$quietClient = new Client(openTelemetry: false);

$message = $client->messages->create(
    maxTokens: 1024,
    messages: [['role' => 'user', 'content' => 'Hello, Claude']],
    model: 'claude-opus-5-6',
    requestOptions: ['openTelemetry' => ['conversationId' => 'conv_42']],
);
```

Switching spans off replaces the whole array with the boolean `false`, and it concerns only the client built that way, here `$quietClient`. The conversation ID rides along as a fourth argument next to `maxTokens`, `messages` and `model`, so the request itself needs no other change.